The claude-quickstarts OpenShell demo for Claude Managed Agents can be set up by hand with a one-time sequence in its directory, followed by a long-running script:

```sh
ant apply .
cp .env.example .env
./start.sh
```

Between the second and third commands, the user mints a key for the new environment in the Console (Environments -> the environment -> Keys), then uncomments `ANTHROPIC_ENVIRONMENT_KEY=` in `.env` and sets it. `start.sh` builds the image, polls the environment for sessions, and is left running.